**`view="full"` on `memories.list`**

`view="full"` is the argument that makes `client.beta.memory_stores.memories.list` include file content in its response. The method, in the Anthropic Python SDK, lists the contents of a Claude Managed Agents memory store, a named container for the text files an agent keeps between sessions. Pass the store's ID first. Memory stores are in public beta, and their methods need a recent SDK release.

```python
page = client.beta.memory_stores.memories.list(
    store.id,
    view="full",
)
```